Socialinsider is a plugin listed in the Claude marketplace, and its subject is social media analytics. It covers six platforms: Instagram, Facebook, TikTok, YouTube, LinkedIn and X. The plugin works from the user's own Socialinsider account, bringing that account's analytics to Claude so that Claude can work with figures from any of those six networks.